**Should I wrap my `claude-fable-5-2` calls in retry code that resends to another model after a refusal?**

On the Claude API you can let the server do that. With the beta server-side `fallbacks` parameter, a policy decline makes the API re-run the same request on the fallback model inside the same call, so you send no second request. Including `fallbacks` by default is recommended for `claude-fable-5-2` code.

You have to opt in. A request without the parameter simply stops when it is refused. A final `stop_reason: "refusal"` is still possible with fallbacks and means the whole chain refused.

The Batches API rejects the parameter. It is unavailable on Amazon Bedrock, Vertex AI and Microsoft Foundry, and it isn't listed for Claude Platform on AWS. On those platforms, register the client-side `BetaRefusalFallbackMiddleware` on the client.